`installedUpdateEnforcementHours` ("Installed-update enforcement window") is an integer key from 1 to 72 in the managed configuration of Claude Desktop on 3P (third-party deployments), available since version 3.6556.1. It sets how many hours pass before Claude restarts for a newer version installed while it was open. It applies only while `disableAutoUpdates` is on and the restart controlled by `installedUpdateEnforcementEnabled` is on. Unset, Claude waits 72 hours and then until the device is idle, meaning 10 minutes without input. Setting a number skips the idle wait.